**GET succeeds, but POST and DELETE fail on the same Claude Tag entry**

`GET /domains/{domain_id}` may return an allow or block entry from a Claude Tag Bundle while `POST` and `DELETE` on that path both answer `400`. This pattern appears when the entry carries a setting beyond what the Claude Tag API, in beta for Claude Enterprise organizations only, is able to set. Such an entry is a read-only entry. Its response shows `read_only` as `true`, and the failed writes report `domain_read_only`.